**Comparing prompts without keeping them**

How can the Claude API say where two prompts differ if it does not store them? Cache diagnostics, the feature for investigating prompt cache misses, works from fingerprints. A fingerprint is made of cryptographic hashes and token-count estimates and contains no raw prompt content. Prompts and Claude's outputs are not stored. The fingerprint is retained for a short time, is limited to your organization and workspace, and is not used for anything else. The feature's zero data retention (ZDR) eligibility is qualified, with restrictions for Covered Models.

Each fingerprint is keyed by the `id` of the response to the request it describes. A developer therefore names the request to compare against by putting the previous response's `id` in `diagnostics.previous_message_id`. The API builds a fingerprint for the incoming request, sets it against the stored one, and returns a `diagnostics` object describing the first place where they diverge.

That place is reported as one of four parts of a request: model, system prompt, tools, or message history. Common mistakes map onto these parts directly. A timestamp interpolated into the system text changes the system prompt. Listing the same tools in a new order changes the tools. Rewriting something said earlier in the conversation changes the message history.

These changes matter because prompt caching reduces latency and cost only when the beginning of the prompt is byte-for-byte identical to a recent request. Edits that look harmless to a reader still break that condition and silently invalidate the cache.